**The person who acted and the person affected can differ in Claude for Government audit events**

Suppose an administrator promotes a colleague from Owner to Primary Owner in Claude for Government. The resulting Compliance API event involves two people, so a collector should not assume that the actor is the user the event concerns. The administrator appears in the `actor` block. The colleague appears in the top-level `user_id` and `user_email` fields, next to `"old": "owner"` and `"new": "primary_owner"`, which record the move between roles. The event type for this activity is `user.role_changed`.